**Q: Can I put `example.com, example.org` in `email_domain` for a Claude apps gateway policy? And do I include the @?**

A comma-separated value won't work. In the `match` block of a Claude apps gateway policy, `email_domain` takes one bare domain:

```yaml
match: { email_domain: example.com }
```

Before validating, the gateway trims the value and removes a single leading `@`, so `@example.com` passes. If what remains still contains an `@`, whitespace, or a comma, the gateway refuses to boot and reports the field by name. That rules out your two-domain string, which has both a comma and a space, as well as a full address such as `dev@example.com`. An empty `email_domain` stops the boot too. Versions before v2.1.232 started with such values.